**Setting up IAM for Claude Managed Agents on Amazon Bedrock. Can I copy the policy from the role my app signs with onto the role the session uses?**

Copying won't give you the right result, because the two roles need different permissions. One role signs the requests your application sends to Amazon Bedrock. The other is the role a session runs as, named by the agent's `execution_identity` field unless the session names another.

Claude Managed Agents, in beta on Bedrock, also has its own `bedrock:` IAM actions. AWS's guide to Claude Managed Agents lists the permissions for both roles, so build each policy from the matching list at `https://docs.aws.amazon.com/bedrock/latest/userguide/claude-managed-agents-bedrock.html`.